**Q: If I'm the one asking for Workload Identity Federation on our build system, will the builds end up calling Claude as me, with my access?**

No. With Workload Identity Federation (WIF), the method that lets CI jobs, servers, and clusters with an identity provider call the Claude API using short-lived tokens, your code acts as a service account. A service account is a named identity that belongs to your organization and isn't a person, so the API sees it, not you, as the caller.

Its access is scoped to one workspace. Acting as you is what CLI sign-in does, and that method is meant for your own computer. An organization admin sets up WIF in the Claude Console.